**Q: I remember needing 1024 tokens before Claude would cache anything. Does that hold for Opus 5.6 and the Fable models?**

No, those have a lower floor. The minimum cacheable prefix, the shortest prompt prefix that a `cache_control` marker will cache, is 512 tokens on these models:

- Claude Opus 5.6, Opus 5.5 and Opus 5
- Claude Fable 5, Fable 5.1 and Fable 5.2
- Claude Mythos 5, Mythos 5.1 and Mythos 5.2
- Claude Sonnet 5.6 and Sonnet 5.5
- Claude Haiku 5.5

Confirm the values in the prompt caching docs before you depend on them. The 1024 figure you recall does apply to some other models, including Opus 4.8 and Claude Sonnet 5, so check the exact version.